**Q: Coming from antibody work, I expected pass/fail developability flags like TAP. Why does the binder-gauntlet dossier only compare my miniproteins with reference proteins?**

Anthropic's binder-gauntlet skill gives two reasons in its caveat file, `references/honest-limits.md`. First, it states that "There is no validated computational developability gauntlet for de novo miniproteins". Second, it says that antibody flag sets, naming TAP and clinical-stage assay panels, "are calibrated on IgGs and do not transfer." With no validated screen for miniproteins and antibody flags that do not carry over, the dossier handles developability values differently: "Values are shown against reference proteins for orientation, not as pass/fail." Use the comparison to see where a design sits relative to the reference proteins, without reading it as a verdict.